# Decision guide: where should a Claude Code session run?

Claude Code can do its work in an Anthropic-hosted cloud environment, on your organization's infrastructure, or on your own computer. A cloud environment is the set of network access rules, environment variables, network secrets, and setup script that a cloud session runs with. Cloud sessions are available on Pro, Max, Ultra, and Team plans, and to Enterprise users with a seat that includes Claude Code.

**The task needs files or a network that only your machine has.** Choose Remote Control. It connects the web and mobile interfaces to a session on your own machine, and that session uses your machine's network and files. No cloud environment is involved.

**Your organization wants cloud sessions on infrastructure that it operates.** Choose a self-hosted environment. These are still cloud sessions, but they run on the organization's own infrastructure. Every surface that starts a cloud session can route to one: the Desktop app, the Claude mobile app, claude.ai/code, `claude --cloud`, cloud scheduled tasks, and Claude Tag.

**The work should happen on a schedule.** Choose a cloud scheduled task. Its runs draw on the same environments as other cloud sessions and follow the same network access levels, so an environment you have already configured can serve scheduled work too.

**The work begins in Slack.** Choose Claude Tag. Sessions that Claude starts from Slack run in the same cloud environments as the rest of your cloud sessions, and you can set which environment a Claude Tag channel uses. In a self-hosted environment, a Claude Tag session has requirements to meet before it can use Claude Tag bundles.